"We already signed the health-data agreement with our cloud provider, so we're covered, right?" A developer asks this while planning a tool that turns physical therapists' visit notes into patient handouts with Claude on Amazon Bedrock. She intends to switch on Anthropic's enterprise safeguards for those requests.

The answer is no. Enterprise Frontier Safeguards (EFS), in beta on Amazon Bedrock, must not be used for any traffic that includes protected health information (PHI). A Business Associate Agreement (BAA) with the cloud provider does not lift that restriction. If the visit notes contain PHI, the requests that carry them have to stay off EFS.

A second rule concerns a different agreement: when a company holds a BAA with Anthropic itself, EFS is not currently available to that organization on Bedrock at all.